A freelancer building a bot for a theater company pastes his server's address into Zoom Marketplace, clicks Save, and never sees the green checkmark. On save, Zoom sends an `endpoint.url_validation` request, and his server has to send back the right two values. The Zoom Team Chat chatbot example in the Zoom plugin (`anthropics/knowledge-work-plugins`) shows the reply.

The handler takes `plainToken` from `req.body.payload`. It then computes an HMAC, a hash keyed with a secret, using SHA-256 and the webhook secret token stored in `ZOOM_VERIFICATION_TOKEN`. The hex digest becomes `encryptedToken`, and both values are returned as JSON with HTTP 200.

```javascript
function handleUrlValidation(req, res) {
  const { plainToken } = req.body.payload;

  const encryptedToken = crypto
    .createHmac('sha256', process.env.ZOOM_VERIFICATION_TOKEN)
    .update(plainToken)
    .digest('hex');

  return res.status(200).json({
    plainToken,
    encryptedToken
  });
}
```

When URL validation fails, the guide's advice is to ensure that the endpoint returns both `plainToken` and `encryptedToken`.